**Q: I left Claude Code running background work in VS Code while I was away, and it seemed to offer fewer prompt suggestions. Was that deliberate?**

It was. Claude Code 2.1.349 changed prompt suggestions to appear less often after 8 turns in a row that were started by background tasks. The change covers three places: cloud sessions, the desktop app and VS Code. Its stated purpose is to save usage until you're back. Suggestions become less frequent under this condition; they were not removed.